**What does it actually take to start a new MCP Working Group? Who signs off on what?**

SEP-2149 (Final, created 2025-01-15) sets four requirements for forming a Model Context Protocol Working Group (WG). First, there must be a widely acknowledged concern that needs coordination. Then come two pull requests, both gated by CODEOWNERS:

```
docs/community/<name>/overview.mdx
docs/community/<name>/charter.mdx
```

The PR into `overview.mdx` creates the WG and needs approval by Maintainers. The PR into `charter.mdx` adds the group's charter and needs approval from a single Core Maintainer, who should notify all the other Core Maintainers. Finally, the WG Lead approves the initial member list. The two PRs therefore have different approvers: Maintainers for creation, one Core Maintainer for the charter.